**Worked example: from a spoken greeting to a Claude Haiku reply**

This example traces one turn through the first half of the pipeline in the Claude Cookbook's ElevenLabs voice assistant notebook, written in Python. Here `elevenlabs_client` is an `elevenlabs.ElevenLabs` client, `anthropic_client` is an `anthropic.Anthropic` client, and `VOICE_ID` is an ElevenLabs voice identifier.

The user's speech is simulated. ElevenLabs synthesizes "Hello, Claude. " with the model `eleven_v3`, and the returned chunks are written into a memory buffer:

```python
audio = elevenlabs_client.text_to_speech.convert(
    voice_id=VOICE_ID,
    output_format="mp3_44100_128",
    model_id="eleven_v3",
    text="Hello, Claude. ",
)
audio_data = io.BytesIO()
for chunk in audio:
    audio_data.write(chunk)
```

Next the buffer is rewound to its beginning with `seek(0)` and handed to the speech-to-text model `scribe_v1`:

```python
audio_data.seek(0)
transcription = elevenlabs_client.speech_to_text.convert(
    file=audio_data, model_id="scribe_v1"
)
print(transcription.text)
```

In the notebook's sample run this printed `Hello, Claude.`, and the transcription needed 0.54 seconds.

The transcript becomes the user message in a Claude Messages API request. For quick, high-quality answers, the notebook pairs `claude-haiku-5-5` with low effort, which is set inside `output_config`:

```python
message = anthropic_client.messages.create(
    model="claude-haiku-5-5",
    max_tokens=1000,
    output_config={"effort": "low"},
    messages=[{"role": "user", "content": transcription.text}],
)
reply = "".join(b.text for b in message.content if b.type == "text")
print(reply)
```

The response's `content` is made of blocks, each with a `type`. The last expression keeps only the blocks whose type is `"text"` and concatenates their `text` values into one string. In the sample run, `claude-haiku-5-5` answered: "Hello! It's nice to meet you. How can I help you today?"